When a benchmark return cannot be tied to the household, a drift analysis shows "— pending assigned benchmark" in its place, and when no connected system or supplied material gives performance at all, it shows "— pending [system]". Otherwise it carries QTD, YTD, 1-year and 3-year returns, net of fees, against the assigned benchmark, as stated by the system read or by a report that the advisor uploaded or pasted. These are the rules for the Performance line in the Data Note of the drift-analysis template, used by the portfolio-rebalance-review skill in Anthropic's Claude for Financial Advisors plugin.